**Q: I've built unattended jobs before, and they usually go wrong silently. What does the Daily brief quickstart do about missed runs, repeats and broken sources?**

The README for Daily brief, the Claude Managed Agents quickstart in anthropics/claude-quickstarts, says that "Most of the design is about failing well when nobody is watching." It names four mechanisms for those failures. Each source has a bookmark recording where it was last read, so a late or skipped run loses nothing. A ledger of what was already reported stops the agent from repeating yesterday's items. When the agent could not read a source, that source is reported as unreadable and never passed off as a quiet day. Finally, the Slack post is confirmed before anything is recorded.